A support conversation on a Claude message thread has stopped with a summary from threshold compaction (beta), and it needs to go on. Put the `compaction` block alone in an `assistant` message, omitting the other blocks of that response and every message before it. Make that the first message, resend `system`, `tools` and the unchanged beta headers (`message-threads-2026-08-12`, `compact-2026-01-12`), and mark the request as a create request with the edit:

```json
"thread": { "type": "create" },
"context_management": {
  "edits": [{ "type": "compact_20260112", "pause_after_compaction": true }]
}
```